**Q: Which workspaces are on a given telemetry destination? Need the Anthropic Python SDK call.**

It is `client.beta.organization.telemetry_destinations.workspaces.list(destination_id, **params)`, found on the `workspaces` sub-resource of the beta organization telemetry destinations resource.

```python
# client is your Anthropic Python SDK client
page = client.beta.organization.telemetry_destinations.workspaces.list(
    destination_id
)
```

The request is GET /v1/organizations/telemetry_destinations/{destination_id}/workspaces, and the return value is a `SyncPageCursor[BetaTelemetryDestinationWorkspace]` holding that destination's workspaces. For `list`, the `destination_id` is the first argument and can be passed positionally. That differs from the sibling methods `add` and `remove`, where `workspace_id` comes first and `destination_id` is keyword-only.